**Auto-fix: ambiguous, duplicate and no-action events**

Claude Code auto-fix, which has Claude respond to GitHub events on a pull request, doesn't turn every event into a code change. If a reviewer's comment could be interpreted multiple ways, or involves something architecturally significant, Claude asks you before acting. If an event is a duplicate or requires no change, Claude records a note about it in the session and moves on.